A hobbyist keeps an Ubuntu server in a closet and hasn't touched its packages for a long while. Installing Claude Code on it fails with `curl: (35) TLS connect error`, which means the TLS handshake that sets up the encrypted connection failed.

One fix is to update the system's CA certificates, the certificate authority roots that the machine uses to decide which servers to trust. On Ubuntu or Debian the command is:

```bash
sudo apt-get update && sudo apt-get install ca-certificates
```

He can then try the Claude Code install again.

His Mac would need a different route to the same result. On macOS the system curl relies on the Keychain trust store, so the root certificates are refreshed by updating macOS itself. If the TLS error survives the update, a proxy or firewall that interferes with the connection is another cause to check.